The Agent Proxy key is the key that you place on a Claude Code self-hosted Agent Proxy (public beta), in the location where the proxy reads it. You issue it at **Organization settings > Cloud environments**, found at claude.ai/admin-settings/cloud-environments. Issuing it takes permission to manage your whole organization. Update all of an environment's runners before issuing that environment's first key.